`dispatcher`, a key inside `fetchOptions`, is how the Anthropic TypeScript SDK uses a proxy on Node.js. Its value is a `ProxyAgent` from the `undici` package, created with the proxy's URL. Install version 7: on Node.js 22 and 24, the `ProxyAgent` in `undici` 8 doesn't work with the built-in `fetch` that the SDK uses.

```bash
npm install undici@7
```

```typescript
import * as undici from "undici";

const proxyAgent = new undici.ProxyAgent("http://localhost:8888");
const client = new Anthropic({
  fetchOptions: {
    dispatcher: proxyAgent
  }
});
```